# How to add a stop button to a streamed reply

This guide uses the Anthropic TypeScript SDK and a `MessageStream`, the object returned by `anthropic.messages.stream()`.

**1. Start the stream and separate aborts from failures.** The `abort` event fires when the stream receives a signal to abort and carries an `APIUserAbortError`. The `error` event fires when an error is encountered while streaming and carries an `AnthropicError`. `connect` comes first, once the connection with the Anthropic API is established, and `end` is the last event fired in the stream.

```ts
const stream = anthropic.messages.stream({
  model: 'claude-sonnet-5-6',
  max_tokens: 1024,
  messages: [{ role: 'user', content: 'Write a long story.' }],
});

stream.on('abort', (error) => console.log('stopped', error));
stream.on('error', (error) => console.log('failed', error));

function onStopClicked() {
  console.log(stream.currentMessage);
  stream.abort();
}
```

**2. Cancel.** `stream.abort()` aborts the runner and the streaming request, including any in-flight network requests. It does the same thing as `stream.controller.abort()`, where `.controller` is the underlying `AbortController`. Code that consumes the stream with `for await` can cancel with `break`.

**3. Read partial state.** `.currentMessage` returns the current state of the message being accumulated. It is `undefined` when there is no such message, so check before reading from it. The field `.messages` is a mutable array of all messages in the conversation.

**4. Handle the uninterrupted path.** `await stream.finalMessage()` resolves with the last message received from the API and throws if no such message exists. `await stream.finalText()` resolves with the text of that last message. When you only need to wait, `await stream.done()` is an empty promise that resolves when the stream is done.